Server certificate renewal on a Claude Enterprise MCP tunnel is scheduled differently depending on the deployment method. With Helm, the chart schedules it. With Docker Compose, scheduling is your job. The certificate identifies your proxy to Anthropic, and when the tunnel stack's setup component creates it, it lasts 90 days. If it expires, requests fail. These details assume certificates from the setup component, since upkeep differs when you use your own.